**Can I attach our internal customer number when registering a client with Claude from Python? Also, some clients buy API access from us and others just use our app.**

Both are handled in the Python SDK's `client.user_profiles.create`, which registers an end customer as a user profile. `external_user_details` is a dictionary that can carry a `reference_id`, and `name` holds something like the company's name. Set `access_type="passthrough"` for clients buying API access from you; omit it for app users, as the default is `application`.

```python
profile = client.user_profiles.create(
    name="Northwind Robotics",
    access_type="passthrough",
    external_user_details={"reference_id": "cust-887"},
)
```

A company gets one profile, not one per person. The call isn't idempotent, so store the returned ID.